A subscription feature is heading toward release, and its ticket has landed with Samuel, the company's product counsel. He needs a thorough legal pass that ends in concrete tasks for the team.

The Product Counsel Plugin in Anthropic's claude-for-legal repository has a command for this, `/product-legal:launch-review [PRD or ticket]`. It accepts either a PRD (product requirements document) or a ticket. With a ticket, the call looks like this:

```
/product-legal:launch-review PROJ-1234
```

The command runs a full launch review against the company's framework. It works category by category and returns action items. The review is calibrated to Samuel's company because it reads the risk calibration table that the plugin's cold-start interview built from past launch reviews. If a tracker is connected, it also pulls the ticket's context. Samuel receives a draft, which he reviews and verifies before deciding.